**Interview round: reasoning about latency evidence on the Claude API**

These questions test whether a candidate can run a measured latency search, in which many changes to a Claude API workload are weighed on an eval.

**"Change A saved two seconds and change B saved three. What do they save together?"**
A strong candidate declines to answer five. A stack of changes counts only once that exact configuration has been measured, so the sum is a guess until the stack has been run.

**"The same change saved three seconds on the current model. What will it save on a smaller Claude model?"**
The figure is only an estimate there. For that reason combinations of changes are run on every configuration (model, effort and thinking setting) that the search carries forward. A careful candidate adds that per-message effort is reset for each of those configurations to the levels it accepts.

**"Why not keep A switched on while testing B?"**
Doing so lets the testing order decide the verdicts. Outside the model, effort and thinking sweep, each lever gets one measurement against the baseline, the current setup. The levers follow the workload profile's order, and each uses the cheapest route able to detect it.

**"The cheapest route for B was timing one request. Is B finished?"**
It is not. A single-request timing shows seconds only, and so does an estimate sized from logs. B still meets the eval once, inside a combination or in the passes that remove each kept change once. Had B been sized from logs, it would not be crossed into the combinations.